`SessionKey` is the Claude Agent SDK type that addresses one transcript in a `SessionStore`, the adapter that mirrors transcripts to your backend. Its `projectKey` is a stable, filesystem-safe encoding of the working directory. Its `sessionId` holds the session UUID. The optional `subpath` is present when an entry belongs to a subagent transcript or a sidecar file instead of the main conversation. Python spells the first two fields `project_key` and `session_id`. The TypeScript definition is:

```typescript
type SessionKey = {
  projectKey: string;
  sessionId: string;
  subpath?: string;
};
```